**Q: I don't want users clicking "trust" on unknown servers in Claude Desktop. Can an admin turn that prompt off?**

Yes, when Claude Desktop uses the device's OpenSSH client for SSH remote sessions. First, put the host keys in the client's system-wide `known_hosts` file, such as `/etc/ssh/ssh_known_hosts`, or distribute a host certificate authority. Second, add this to the system-wide configuration file, such as `/etc/ssh/ssh_config`:

```
Host *
    StrictHostKeyChecking yes
```

Where the setting applies, `ssh` refuses any host whose key it can't verify. Three caveats matter. That configuration file also controls other uses of the client, including `git` over SSH. A user is able to override the setting. And `ssh` still accepts a key that the user puts in their own `known_hosts` file.